Tobias, a freelance translator, now gets usable drafts from Claude quickly. He splits up jobs sensibly, writes clear requests and checks the results. What nags at him is a different question: whether he is using AI in a way that is open and that he can answer for. Better prompts do not seem to settle it.

The AI Fluency Framework from Claude Academy separates these two concerns. Three of its competencies, Delegation, Description and Discernment, focus primarily on effectiveness and efficiency, which is the ground Tobias has already covered. The fourth, Diligence, addresses the ethical and safety aspects of working with AI, so that collaborations are responsible, transparent and accountable. His next step is the Diligence lesson in "AI Fluency: Framework Foundations", which follows the lesson on the Description-Discernment loop.